`id` and `role_ids` are two fields in the example response of the Claude API's beta Create RBAC Group endpoint (`POST /v1/organizations/rbac_groups`, Claude Enterprise organizations only). There, `id` identifies the group and begins with `rbac_group_`, while `role_ids` is an array of role IDs beginning with `rbac_role_`. These are the example values:

```json
"id": "rbac_group_012rppKaSVsmTo6NqRDXQXNF",
"role_ids": [
  "rbac_role_016J8xVtKpDq3Wy9ZmN2hR4s"
]
```